Anthropic's example code for a Claude login assumes a JWT from an identity provider (a client assertion), read from a file and sent in `client_assertion` next to `client_assertion_type`. Your app may not work that way. If it has no assertion because it is a public client, delete the file-reading function and both fields. If it holds a secret, swap the pair for a single field named `client_secret`. These options apply to Sign in with Claude, which is in beta on Claude Platform.